Oleg never put his company's GitHub Enterprise server on the network allow list, so he is surprised when a data engineer adds a plugin marketplace from a private repository on it. This is expected in Claude Desktop on third-party (3P) 20.24353.0 or later. If the administrator set up the local GitHub connector for github.com or for a GitHub Enterprise server, a user can add a marketplace from a private repository on that server with **Connect GitHub**, even if `allowedEgressHosts` leaves the server out.

The exception is narrow. A public repository on github.com still needs the `allowedEgressHosts` entry, and so does a repository that the user opens with an access token. To keep users from adding marketplaces through **Connect GitHub**, Oleg sets `userPluginMarketplacesEnabled` to `false`.